**Q: One Zoom RTMS backend, two kinds of webhook payloads: meetings and Video SDK sessions. How do I pick the right ID for the signature?**

Fall back from one field to the other. Meeting payloads carry `meeting_uuid`, while Video SDK payloads carry `session_id`. The RTMS troubleshooting guide in the partner-built Zoom plugin of Anthropic's knowledge-work-plugins repository selects whichever is present and passes it to the signature function with the clientId, streamId and clientSecret:

```javascript
// Extract the correct ID based on product
const idValue = payload.meeting_uuid || payload.session_id;
const signature = generateSignature(clientId, idValue, streamId, clientSecret);
```

Keep in mind that for Video SDK apps, `clientId` is the SDK Key and `clientSecret` is the SDK Secret.